# Worked example: two reminders in one batch call

A Python application built along the lines of the Claude Academy course "Claude with Google Cloud's Vertex AI" offers Claude a `set_reminder` tool. It also offers a batch tool, which is a developer-defined tool whose input lists calls to other tools. The batch tool's schema reads:

```python
batch_tool_schema = {
    "name": "batch_tool",
    "description": "Invoke multiple other tool calls simultaneously",
    "input_schema": {
        "type": "object",
        "properties": {
            "invocations": {
                "type": "array",
                "description": "The tool calls to invoke",
                "items": {
                    "type": "object",
                    "properties": {
                        "name": {"type": "string", "description": "The name of the tool to invoke"},
                        "arguments": {"type": "object", "description": "The arguments to pass to the tool"}
                    }
                }
            }
        }
    }
}
```

The exchange then takes three messages.

**First message.** The user asks for two reminders, one for a doctor's appointment and one for taxes being due.

**Second message.** Claude responds with a single `batch_tool` call. Its `invocations` array has two items. Both carry `set_reminder` as the `name`, and their `arguments` objects hold the details for "Dr appt" and "Taxes due" respectively.

**Third message.** The application runs both invocations and sends one follow-up containing all the results.

Without the batch tool, Claude would often have made a separate request for each reminder. With it, the course reports that Claude is much more likely to group related operations like these, a finding it gives for Claude in general rather than for a specific model version. Completing the work in one request, one batched response and one set of results cuts latency and makes the application more efficient.